Group mappings appears under People in an organization's admin view once directory sync (SCIM provisioning) is connected in Claude for Government. There, groups from the agency's identity provider are mapped to seat tiers and roles. Provisioned members then hold their mapped seat tier and role on the Users page. When mapping roles, start with a group that holds all of the organization's Owners and no one else, and map that group to Owner.